On the to-do list for a plumbing-dispatch tool are three chores: show Claude's reply as it is generated, try again when a call fails, and turn failures into something the code can handle. The developer has budgeted a week to write all this over raw HTTP.

Anthropic's client SDKs already include it. Streaming, retries and error handling are built in, and the SDKs come in many popular languages, including Python, TypeScript, C#, Go, Java, PHP, Ruby and Rust, with Rust in beta. The dispatch tool is Ruby, so he runs `bundle add anthropic` and calls the Messages API through the client:

```ruby
require "anthropic"

client = Anthropic::Client.new
message = client.messages.create(
  model: Anthropic::Model::CLAUDE_OPUS_5_6,
  max_tokens: 1024,
  messages: [{ role: "user", content: "Draft a text saying the plumber is running late." }]
)
puts(message.content)
```